**Q: I assumed I'd have to copy Claude's journal entries out of the chat and save them myself. Can Cowork put them straight into my accounting folder?**

It can. Before you start the task, point Claude Cowork to the folder where you want the final journal entries saved, and Claude can write the reconciliation output directly there. In the Claude Desktop app, you give Cowork access to a folder by selecting **Work in a folder** in the chat bar. Do this ahead of the reconciliation, and keep the app open while Claude works, because Claude reaches local files through Claude Desktop while it is open.